`audience` and `tid` matches in an Anthropic federation rule do not identify a specific Azure workload. Any identity in the Microsoft Entra tenant can request a token for the registered Claude API audience. A Workload Identity Federation rule without an `oid` (or `azp`/`appid`) match, or with a wildcard or partial-GUID `subject_prefix`, authorizes every managed identity and service principal in the tenant. This `match` block is too broad:

```json
"match": {
  "audience": "<APP_ID>",
  "claims": { "tid": "<TENANT_ID>" }
}
```